Anthropic's case study on Copy.ai, a go-to-market AI platform then using the Claude 3 models Opus, Sonnet and Haiku, made two claims about output quality. It stated that Claude produced high-quality, creative content that minimized the need for extensive editing and revisions. It also described Claude models as adept at maintaining brand consistency and at uncovering creative angles that humans may overlook.